**An older MCP server sends results with no `resultType`. Should my client reject them?**

*I upgraded my client to Model Context Protocol 2026-07-28, where I understood that field is mandatory, so I was going to raise an error when it's missing.*

Don't raise an error for those servers. The requirement to include `resultType`, the field that tells a client how to parse a result, applies to servers implementing protocol version 2026-07-28. Earlier protocol versions don't have the field. For backward compatibility, when your client receives a result from a server implementing an earlier version, it MUST treat the absent `resultType` as `"complete"`. Parse such a result just as you would one that says `"resultType": "complete"`.